A creative director at an agency is preparing a talk on how AI changes which projects get approved. He wants a quotation from someone inside an AI media company that describes the effect on planning, with the speaker correctly named.

Anthropic's case study on Runway offers one. Anthony Maggio, Chief Product Officer at Runway, said: "Teams are saying yes to the even more ambitious ideas, the ones that used to die in the planning meeting because nobody had the time or budget to make them." He was describing teams using Runway Agent, the company's creative agent with Claude as its reasoning layer. The remark points to two old barriers, time and budget, and matches the case study's findings that work often takes hours where it took days, according to Runway, and that a finished piece costs far less to produce.